**Q: Do I have to write my own pagination loop for Claude usage analytics when I use the `ant` CLI or the SDK?**

No. With the Usage and Cost Analytics API (beta), both tools request the remaining pages for you while you read through the results. One consequence catches people out: `limit` controls how many rows arrive per page and places no cap on the total. This Python SDK loop prints every matching row, fetched ten at a time:

```python
import anthropic

client = anthropic.Anthropic()

rows = client.beta.organization.analytics.usage.list(
    starting_at="2026-09-01T00:00:00Z",
    ending_at="2026-09-08T00:00:00Z",
    group_by=["model"],
    limit=10,
)

for row in rows:
    print(row.group.model, row.usage.total_tokens)
```

Underneath, the raw JSON response has four top-level fields: `data` with the rows, plus `has_more`, `next_page` and `data_refreshed_at`.